A contract developer has renamed a prompt file, touched a skill and edited a Windows script in Anthropic's financial services repository. She wants to know whether anything is broken before she records the change.

The CLAUDE.md of anthropics/financial-services says to run this before committing:

```
python3 scripts/check.py
```

The script does four checks. It lints every manifest. It verifies that all `system.file`, `skills.path` and `callable_agents.manifest` references resolve, so a reference left pointing at her old filename would be caught. It fails if any `agent-plugins/<slug>/skills/` copy has drifted from its `vertical-plugins/` source. It also rejects non-ASCII bytes in a `.ps1` PowerShell file that lacks a UTF-8 BOM (byte order mark), because Windows PowerShell 5.1 decodes such a file with the machine's ANSI code page and can fail to parse it.